**Questions and answers on grant limits in the Binder Gauntlet guide**

Binder Gauntlet, part of Anthropic's anthropics/life-sciences GitHub repository, is a guide to designing de novo miniprotein binders. It includes a template use case statement for the program that grants model access. These answers follow that template and the guide's notes on it.

**What is a grant, and how large is it?**
The guide describes each grant as one team together with its declared use case, holding up to 100 seats.

**Is an organisation limited to one?**
No. An admin can add another use case in the Verification Portal, and the addition is reviewed like the first one.

**Does every grant apply everywhere?**
At the time the guide was written it did not. Outside Claude Science and the Console, only the organisation's default grant applied.

**Can the binder design grant be used for other projects?**
The template's exclusions paragraph says it cannot: the organisation commits not to use the grant for work outside the declared categories.

**Which data stays out of sessions?**
Three kinds are listed in the same paragraph as never to be submitted. They are patient-derived sequences, protected health information and customer-level clinical data.

**May the model help with laboratory follow-up?**
Partly. Help with planning the expression constructs or the binding assay fits under the statement's results paragraph, only as far as planning goes.

**What happens once assay results arrive?**
Reviewing assay data and designing the next round are covered by a different library entry, design-make-test-loop. The guide says that entry is better declared when the team reaches that stage.